**Q: Which `ant` flags cover project, location and workspace for Claude Models on Google Cloud (Anthropic managed)?**

The `ant` CLI has a `--google-cloud-*` family of four global flags for Claude Models on Google Cloud (Anthropic managed):

- `--google-cloud-project`
- `--google-cloud-workspace-id`
- `--google-cloud-location`
- `--google-cloud-base-url`

Use them in place of the general `--workspace-id` and `--base-url` flags. The names are close enough to mix up: `--base-url` is the CLI's general override for the API base URL, and `--workspace-id` is the general flag behind the `anthropic-workspace-id` header. On this Google Cloud offering, the workspace goes in `--google-cloud-workspace-id` and the base URL in `--google-cloud-base-url`.